**We run several Contentful spaces. Am I right that the Contentful Remote MCP App uses one global tool setting for all of them?**

No, each space gets its own configuration. Once the Contentful Remote MCP App is installed, space admins have a dashboard that controls exactly which Contentful tools are available to AI clients. The Contentful MCP listing in the Claude marketplace offers two examples: enabling read-only access for marketing teams that are auditing content, and unlocking write tools for developers who are building agentic workflows. Because the configuration belongs to the space, one space could be set up the first way and another the second way.